**I usually put SANs in the CSR and carry them over with `-copy_extensions`. Why do the MCP tunnel cert commands bother with a separate file?**

Portability is the reason. The `-copy_extensions` option exists only in OpenSSL 3.0+, while the manual install of MCP tunnels on Claude Platform (research preview) accepts `openssl` 1.1.1 or later. Supplying extensions with `-extfile` keeps the signing command working on OpenSSL 1.1.x:

```bash
cat > data/tls.ext <<EOF
subjectAltName = DNS:${TUNNEL_DOMAIN},DNS:*.${TUNNEL_DOMAIN}
authorityKeyIdentifier = keyid,issuer
extendedKeyUsage = serverAuth
EOF

openssl x509 -req -in /tmp/server.csr \
  -CA data/ca.crt -CAkey data/ca.key -CAcreateserial \
  -out data/tls.crt -days 90 \
  -extfile data/tls.ext
```

Here `/tmp/server.csr` is the server's signing request, and the extensions come from `data/tls.ext` at signing time.